A technical writer has a scratch script that demonstrates a feature of the Anthropic Python SDK, and she would like to contribute it so others can learn from it. The script has an old model name, hard-coded settings, an import from a private module and some leftover debugging output.

In the anthropic-sdk-python repository, each example is a runnable script under `examples/` that works against a real backend. CLAUDE.md lists four expectations: use current model IDs, read configuration from the environment, stay on public API, and leave out debug prints and workarounds. Her script needs all four fixes. The README's getting-started code shows configuration read from the environment:

```python
client = Anthropic(
    api_key=os.environ.get("ANTHROPIC_API_KEY"),  # This is the default and can be omitted
)
```